**Q: How specific does the market overview have to be in a deck built with the competitive-analysis skill from anthropics/financial-services?**

It has to be quantified and cited. Step 1 of the skill's workflow, called market context, covers market size, growth, drivers and headwinds, all with sources. The skill shows the standard through a pair of sample sentences.

Its example of a correct statement is: "Embedded payments is $80-100B in 2024, growing 20-25% CAGR (McKinsey 2024)". That line gives a dollar size, a year, a compound annual growth rate and a named source.

Its example of a wrong statement is: "The market is large and growing rapidly". That line carries no number, no date and no citation.